Gwen runs the API gateway at a publishing firm, and the gateway forwards only the request headers that she has put on its list. A colleague's new tool lists environments through the Claude API, so she needs to know which Anthropic-specific headers may appear on that call.

The beta List Environments endpoint, `GET /v1/environments`, accepts three such headers, and all three are marked optional:

- `anthropic-version`, a string
- `anthropic-beta`, an array of `AnthropicBeta` values
- `anthropic-workspace-id`, a string

The sample request to `https://api.anthropic.com/v1/environments` sends the first two, as `anthropic-version: 2026-10-21` and `anthropic-beta: managed-agents-2026-04-01`, alongside an `Authorization: Bearer` header carrying the API key. The sample for Claude Platform on AWS also sends `anthropic-workspace-id`. Gwen can add all three names to the gateway's list, along with `Authorization`.